**Naming the workspace in an AWS review lookup**

Signing credentials and a version date are not all that the AWS curl sample sends when it fetches a flagged message. Its last line also states a workspace, taken from `$ANTHROPIC_AWS_WORKSPACE_ID`:

```bash
curl https://aws-external-anthropic.$AWS_REGION.api.aws/v1/compliance/review/items/$ITEM_ID \
    -H 'anthropic-version: 2026-10-21' \
    --aws-sigv4 "aws:amz:$AWS_REGION:aws-external-anthropic" \
    --user "$AWS_ACCESS_KEY_ID:$AWS_SECRET_ACCESS_KEY" \
    -H "x-amz-security-token: $AWS_SESSION_TOKEN" \
    -H "anthropic-workspace-id: $ANTHROPIC_AWS_WORKSPACE_ID"
```

For Get Review Item, the beta Compliance API call on Claude Platform on AWS, the header that holds this value is `anthropic-workspace-id`.